**Q: I assumed `skills/list` in the MCP Skills Extension gives a short summary of each skill, like a name and a blurb, and the details come later. Is that how it works?**

No. In SEP-2640, the MCP Skills Extension proposal (created 2026-04-23), each entry returned by `skills/list` is a complete manifest of the skill, and this is a deliberate design choice. The entry carries the skill's `frontmatter` verbatim, meaning the YAML frontmatter of its `SKILL.md` unchanged. It also carries the skill's full `resources` set together with digests. The entry is not a summary waiting to be filled in by a follow-up call. A listing as a whole may be empty or partial when a server's catalog is large, generated or otherwise unenumerable, but an entry that does appear is already complete.